# How to fix toolchain problems in a Zoom Video SDK build on Linux

Three errors in a Zoom Video SDK for Linux build concern the tools and settings around the code: the CMake version, a system package and the C++ language standard. The fixes below are those of the build-errors guide in the Zoom plugin, a partner-built Claude plugin in Anthropic's knowledge-work-plugins repository.

**If the error is "CMake version too old".** CMake is the program that configures the build, and the guide replaces it with the latest release from Kitware's APT package repository. The first command downloads Kitware's key, passes it through `gpg --dearmor` and writes it to `/etc/apt/trusted.gpg.d/kitware.gpg`. The remaining commands add the repository with the entry `focal main`, refresh the package lists and install CMake.

```bash
wget -O - https://apt.kitware.com/keys/kitware-archive-latest.asc | gpg --dearmor - | sudo tee /etc/apt/trusted.gpg.d/kitware.gpg
sudo apt-add-repository 'deb https://apt.kitware.com/ubuntu/ focal main'
sudo apt update
sudo apt install -y cmake
```

**If the error is "Could not find glib-2.0".** The name in the message differs from the name of the package to install. The package is `libglib2.0-dev`, the development package for GLib.

```bash
sudo apt install -y libglib2.0-dev
```

**If the error is "ISO C++17 does not allow dynamic exception specifications".** This message comes from the compiler. The guide states that the SDK requires C++17, and its solution is a pair of CMake settings: one selects standard 17 and the other marks that standard as required.

```cmake
set(CMAKE_CXX_STANDARD 17)
set(CMAKE_CXX_STANDARD_REQUIRED ON)
```

The first two fixes are shell commands run with `sudo` on the build machine, while the third is an edit to the project's CMake configuration.